# Writing surfaces in a K-12 lesson file

Anthropic's `k12-lesson-plan-creation` skill (GitHub repository anthropics/k12-teacher-skills) describes each lesson in a file called `lesson.json`, where pages are composed of typed blocks. Three block types give students somewhere to write.

The `answer_box` is the general one: space that follows a task. When `height_pt` is left out, the box takes its size from the grade band.

| Grade band | Approximate height |
|---|---|
| K-2 | 200pt |
| 3-5 | 150pt |
| 6-8 | 130pt |
| 9-12 | 115pt |

Boxes for grades K-5 come with ruled handwriting lines, apart from math, where the default is open space. The `ruled` field settles the matter explicitly: `ruled: true` puts lines in at any grade, which suits answers made of composed sentences, and `ruled: false` leaves the box open for a drawing or a sketched model.

A `fill_table` is an organizer that students complete, such as an observation log, a comparison grid or an evidence collector. Giving `rows` a count produces blank rows. Giving it a list mixes filled rows with blank ones, so `[["cap","cape"], [], []]` shows one worked row followed by write-in space. A row like `[["Shell", "", ""]]` has a label and empty cells, and the instruction line above it should state what belongs in each blank: a ✓, yes/no or a word.

The `number_line` is drawn from `min`, `max`, `ticks` and optional `marks`. Without `ticks`, it has 10 evenly spaced segments. With `ticks: 0`, it is a bare line that shows only the `min` and `max` end labels, which students partition themselves.

These surfaces overlap in purpose. A task that students answer in a `fill_table` or on a `number_line` has its writing surface already.